**Taking inventory of the batches in a Workspace**

*I inherited a project that uses Claude's Message Batches API, and nobody wrote down which batches were submitted. Can I enumerate them from Python?*

Yes, the list endpoint covers all Message Batches in your Workspace, and it is also a way to find a batch's `id` when you no longer have the create response. The endpoint returns its results in pages, but you don't need to manage them yourself in the Python SDK: as you iterate, it requests additional pages whenever they're needed.

```python
import anthropic

client = anthropic.Anthropic()

for message_batch in client.messages.batches.list(limit=20):
    print(message_batch)
```

Any `id` you find this way can be passed to `client.messages.batches.retrieve` to check that batch's status.